**Q: What's the difference between `thinking` and `effort` in the Claude API? They both seem to make Claude work harder.**

They control different things. The `thinking` parameter decides whether Claude reasons in thinking blocks before it gives its answer. The `effort` parameter, set as `output_config.effort` in the Messages API, decides how much work Claude invests in the response as a whole, which covers text, tool calls and any thinking.

The two overlap in adaptive thinking mode, where Claude determines for itself when and how much to think. In that mode the effort level also governs how often Claude thinks and how deep the reasoning goes. On models where adaptive thinking is available, effort is the recommended control for thinking depth.